**If a conversation falls back from Claude Opus 5.6 to Claude Opus 5, are the earlier thinking blocks still prefix-checked?**

On the Claude API, not on the fallback request. The prefix check, which compares `system`, `tools`, and earlier messages with what preceded a thinking block when it was produced, needs two conditions at once. A model with preserved thinking must have produced the block, and the request must go to such a model as well. Claude Opus 5.6 qualifies, but Claude Opus 5 doesn't: on the Claude API it doesn't run the check, and the check doesn't cover blocks it produced. As for where the check runs, that's the Claude API and some cloud platforms.